# Who maintains the official MCP Registry

Building the official registry of the Model Context Protocol (MCP), maintaining it, and looking after the server metadata ecosystem around it all fall to one chartered group. That group has a single lead, Radoslav Dimitrov, and uses `#registry-dev` on Discord. Among MCP's active working groups, it appears under the name Registry.